**Q: Can I just flip Enterprise Frontier Safeguards on for the Default Workspace? All our traffic already goes there.**

The Default Workspace can't use Enterprise Frontier Safeguards (EFS). On Claude Models on Google Cloud (Anthropic managed), where EFS is in beta, create a new workspace for it on the Claude Console's Workspaces page (platform.claude.com/settings/workspaces), even if you already have others.

For that workspace, select the **Enterprise Frontier Safeguards** card, select your storage, and add your customer-managed key if you use one. Save a single time, after all of those choices are made. Hold off on sending requests to the workspace until you reach the final setup part, checking your setup, which starts with test requests.